# How to fix a Go module download in a Claude Code cloud session

Claude Code cloud sessions run in a cloud environment, a configuration that sets network access, environment variables and a setup script that runs before Claude starts working. This procedure applies to Anthropic-hosted environments whose network access is **Limited**. There, `go get` can fail for a module on a less common host, such as `go.example.com/mylib`, with errors such as `unrecognized import path` or `The egress proxy does not look this Go module up`.

The fix makes Go skip the Go module proxy for that host, and it needs two settings.

1. Add the module's host, `go.example.com` in this example, to the environment's **Allowed domains** field.
2. Add the same host to Go's `GOPRIVATE` variable. Put this line in the setup script, above every line that downloads modules:

```bash
go env -w GOPRIVATE=go.example.com
```

3. List any further hosts in the same line, separated by commas.
4. Check the environment's environment variables. If `GOPRIVATE` is set there, add the hosts to that value as well, because the environment variable overrides what the setup script writes.
5. If the module's code lives on a different host, add that host to **Allowed domains** too.
6. Start a new session so that the updated script runs, then retry the download.

**Warning:** Go doesn't verify modules against `sum.golang.org` for hosts listed in `GOPRIVATE`. Add a host only if you trust it.